**Handling purchase orders in Zoho Books from the Claude marketplace**

Creating, updating, getting and listing are the four purchase order operations named in one Claude marketplace plugin's tool list. They correspond to `create_purchase_order`, `update_purchase_order`, `get_purchase_order` and `list_purchase_orders`. Only the list tool uses the plural "orders" in its name. This set comes from the Zoho Books plugin on claude.com, whose page says Anthropic cannot verify that the tools will work as intended or stay unchanged.